An engineer is preparing a refunds agent for an online furniture shop on a self-hosted Claude Managed Agents server. The payments MCP server, run by another team, receives two things on each call: a vault credential (a secret stored in a Managed Agents vault) and an agent token (a short-lived JWT that names the agent). He wants proof that the stored credential alone, with no token, gets turned away.

His two testing tools cannot give that proof. The `cma-server check-gateway` command sends no vault credential at all. Testing in a session does not settle it either: neither method shows that the receiver rejects a vault credential sent without a token.

The answer has to come from the receiver's owner. The engineer should ask the payments team to confirm that their MCP server refuses a request that carries the vault credential but lacks the `Agent-Identity-Token` header.